**Placement and setup of the long-output note for Claude Fable 5.1**

Anthropic's long-output note is text for long deliverables on Claude Fable 5.1 at `xhigh` or `max` effort, and it makes thinking much shorter on prose and code requests. It is appended to the end of the user message. Before sending, swap the `[max_tokens]` placeholder for the request's real `max_tokens` value, for example 64,000. The placeholder sits in the first sentence:

```text
Everything produced in one reply, including any reasoning or drafting done before the reply, counts toward a single limit of about [max_tokens] tokens.
```